**Same cases, same spelling, every round**

Comparing rounds of changes to a Claude app requires that each eval case stay in the slice it was first given, so the assignment is set one time and then left alone. The identifiers written down must also line up with the runner's result rows, which may carry path-safe, sanitized versions of the original ids. The authoritative spelling is the `prompt_id` value in `baseline/results.jsonl`, and the assignment goes into `_state.json` in that form.